An engineer building an internal audit tool for an architecture firm has a signed log statement in hand and needs the public keys to check it.

The Access Transparency transparency log (beta, Claude Platform Compliance API) publishes its verifier key set at `GET /v1/compliance/transparency_log/keys`:

```bash
curl --fail-with-body -sS \
  "https://api.anthropic.com/v1/compliance/transparency_log/keys" \
  -H "x-api-key: $ANTHROPIC_COMPLIANCE_ACCESS_KEY" \
  -H "anthropic-version: 2026-10-21"
```

The JSON response has three top-level fields: `type`, which is always `transparency_log_keys`; `origin`, the origin line that every checkpoint (signed log statement) carries; and `log_keys`, the array of keys.

Using the returned `origin` as the expected value looks convenient, but that field is informational only. The tool builds the string `axt.anthropic.com/<organization UUID>` itself, taking the UUID from the Organization page of the Claude Console, and compares each checkpoint against that.